Anthropic's announcement of Claude for Manufacturing, dated November 12, 2026, cited a 2025 survey by the Manufacturing Leadership Council. In that survey, 79% of manufacturers said they enter data manually. Anthropic used the figure to support its point that manufacturing teams can spend much of the day gathering information. Claude for Manufacturing is Anthropic's plugin for manufacturers.